**The first thing cut from the equity research one-pager**

When content has to come off an equity research tear sheet, share price returns go before anything else. The S&P Global plugin's tear-sheet skill judges them to be of low analytical value for this audience. The table in question lists returns over four periods: one month, three months, year to date (YTD) and one year. It appears in the template under the name Stock Performance.